An oncology fellow drafting his first trial protocol wonders how detailed he must be about what could go wrong on the day of treatment or just after it. Anthropic's clinical-trial-protocol skill, in the anthropics/healthcare repository, gives Claude a specific target: list 5-10 specific risks occurring during or shortly after the intervention, under Known Potential Risks in Section 2.3.

For drugs, the list covers common adverse events (AEs) by frequency and severity with citations, serious AEs, and organ toxicities with grades. The skill's sample wording is "Nausea 60-70%, mostly Grade 1-2 (Smith et al., NCT01234567)" for a common AE and "Infusion reactions 5-10%, rare anaphylaxis" for a serious one. For devices, it covers procedural risks such as infection rates and bleeding, device malfunction rates and immediate complications. Risks from study procedures, such as blood draws, imaging contrast and biopsies, are listed as well.